An operations manager has a spreadsheet of a dozen project worries and no way to show leadership which are over, which are being handled and which the team has decided to live with. The ROAM risk management framework, as set out in the stakeholder-update skill of Anthropic's product-management plugin, sorts each risk into one of four classes and says what to record for it. Resolved means the risk is no longer a concern; document how it was resolved. Owned means it is acknowledged and someone is actively managing it; state the owner and the mitigation plan. Accepted means it is known but the team is proceeding without mitigation; document the rationale. Mitigated means actions have reduced it to an acceptable level; document what was done. One added column for the class and one for the note would organize her sheet.